# Comparing three ways to give Claude less to read

Input reduction on the Claude API takes three forms. They differ in what they remove from the context, the material that the model reads on a call.

| Approach | What leaves the context | Typical means |
|---|---|---|
| Trim | Material the task never uses | Delete unused parts of the prompt; send images at the resolution the task needs |
| Defer | Material needed only sometimes | Tool search for tool definitions; skills for instructions |
| Make access efficient | The unneeded bulk of a document or table | A tool that returns one page or selected fields; code execution for tabular data |

Trimming is plain removal. Deferring keeps the material available: tool search holds deferred tool definitions out of context until Claude loads those it needs, and skills treat instructions the same way. Efficient access changes how data arrives. A tool that hands back just the relevant page or fields leaves the remainder of a long document outside the context, and code execution lets Claude query a file of rows and columns in a sandbox.

All three belong to the family of latency levers called loop and output changes, alongside changes to the agent loop and reductions in output tokens. What the family shares is that it alters what the model sees or writes. An eval, a set of test tasks scored for quality, therefore has to confirm each change.

The eval also settles whether a change is worth keeping. Any of these approaches can introduce an extra call or add tokens somewhere else, and the model may use turns retrieving content that it used to read inline.